A custom connector in Claude opens its connection to the remote MCP (Model Context Protocol) server from Anthropic's cloud infrastructure, not from your local device. The rule covers every Claude client, including claude.ai, Claude Desktop, Cowork, and the mobile apps. Cowork and Claude Desktop are no exception even though they run on your computer, because remote connectors are configured and brokered through your Claude account.